The Python worker behind a crossword-clue generator crashed the first time it tried to pause. Its author had taken a Claude API header ending in `-reset`, converted the value to a number and passed it to a sleep call.

Two different formats are involved. `anthropic-ratelimit-requests-reset`, `anthropic-ratelimit-tokens-reset`, `anthropic-ratelimit-input-tokens-reset` and `anthropic-ratelimit-output-tokens-reset` each contain a point in time, written in RFC 3339 format: the moment that limit is fully replenished. A duration comes from `retry-after`, which is the number of seconds to wait before retrying, though not every 429 response carries it.

The fix is to parse `-reset` values as timestamps and `retry-after` as seconds. The reset time marks full replenishment rather than the first moment of available capacity, since the Claude API uses a token bucket algorithm that refills capacity continuously up to the limit.